While reviewing Claude Enterprise logs, an IT auditor named Grace wants to tell which custom roles gained or lost a block on phone apps, and how strict each block was. On Enterprise plans, changes to a role's mobile app restriction appear as `org_role_permission_added` or `org_role_permission_removed` in audit logs. The Compliance API records them as `rbac_role_permission_added` or `rbac_role_permission_removed`.

In both places, the action field of the role events identifies the restriction:

- **Block unmanaged apps** (only Claude for Intune works) appears as `taint_public_mobile_apps_blocked`.
- **Block all mobile apps** appears as both `taint_public_mobile_apps_blocked` and `taint_managed_mobile_apps_blocked`.

Filtering on the first value alone catches both options, so Grace checks for the second to separate them. Individual blocked attempts aren't logged.